Two developers are speeding up a wedding-seating planner whose long chats have become slow to start answering. One of them proposes letting the server remember the conversation between turns. The other, who writes the team's onboarding notes, asks how Claude Platform classifies that option for data handling.

The option is message threads, a beta feature used by adding `thread` to a `/v1/messages` request. Claude Platform lists two data handling categories for it, and the status is the same in both:

| Category | Status |
| --- | --- |
| Zero data retention (ZDR) | Not eligible |
| HIPAA | Not eligible |

The notes can add one technical consequence. Threads don't support organizations that have HIPAA readiness enabled, and the API can report this as a 400 error with the code `thread_unsupported_request` and the value `hipaa` in `error.details.unsupported`. In that case the request is sent with the full conversation and without `thread`.